**Reading the pattern of missed clicks**

The shape of the errors tells you which display setting to inspect in an agent built on Claude's computer use tool. If accuracy is poor throughout, suspect a resolution that is too low and test at 1280x720. If clicks are displaced the same way each time, suspect missing coordinate scaling. For example, with a 1280x720 screenshot of a 2560x1440 screen, the ratio of screen size to screenshot size is 2, so Claude's point (400, 200) has to be clicked at (800, 400). A macOS Retina display adds its 2x device pixel ratio to the calculation.